**I thought exiting with code 2 from a Claude Code hook always blocks whatever is happening. Why does it do nothing on some events?**

Exit code 2 is how a hook says "stop, don't do this," but the outcome depends on the event. Some events describe an action that hasn't happened yet, such as a tool call at `PreToolUse`, and exit 2 blocks it. Others describe something already finished or impossible to prevent. At `PostToolUse` the tool has already run, so exit 2 only shows stderr to Claude.

Two cases need extra care. If the hook exits 2 and also sets `continue: false` in its JSON, the result can differ from the event's usual behavior. Hooks that set `async` have their own rules for exit 2.